When someone sends you a Claude plugin as a `.zip` or `.plugin` file, or you have a plugin folder on your computer, you can put it on your account from claude.ai or the Claude desktop app. For a folder, zipping the folder and zipping what's inside it are both accepted; the requirement is one `.claude-plugin/plugin.json` in the archive. On the plugins page, go to Add (or New) > Upload plugin, pick the file, and confirm with Upload, after which it joins your plugin list. Uploaded files skip Anthropic's directory checks, so trust the sender first. Team and Enterprise members who lack this menu item should ask an Owner.